**sql-queries: BigQuery performance tips**

The sql-queries skill in Anthropic's Data Analyst plugin (anthropics/knowledge-work-plugins) has six performance tips for BigQuery. It says to always filter on partition columns, usually a date, to reduce bytes scanned, and to avoid `SELECT *` because billing is per byte scanned. Before executing a large query, it advises previewing the cost with a dry run. It also recommends clustering for frequently filtered columns within partitions, `APPROX_COUNT_DISTINCT()` for large-scale cardinality estimates, and `DECLARE` and `SET` for parameterized scripts.